A delegate in Claude Enterprise can end up with no role that allows running smart reports, for example after being taken out of the delegates group. Check Organization settings > Roles first if the automatic Smart Reports delegates role may have lost its permission, since that must be restored before anything else. Then click "Add to the Smart Reports delegates role" on the person's row. Manage access labels such a row "Needs the permission".